Midway through a deployment job, Inês's Model Context Protocol (MCP) server asks the user which region to use. The client keeps showing the job as running, and the question appears with no link to the deployment that raised it.

The `input_required` status in SEP-1686 (Tasks, created 2025-10-20) covers this moment. A task is a pollable record of a request's execution, and Inês's server is its receiver. When a receiver sends a request associated with a task, such as an elicitation or a sampling request, it has two obligations. It must move the task to `input_required`, and it must include this metadata in the request:

```json
"_meta": {
  "modelcontextprotocol.io/related-task": {
    "taskId": "786512e2-9e0d-44bd-8f29-789f320fe840"
  }
}
```

This describes the experimental tasks feature in the `2025-11-25` specification. SEP-1686 is preserved as history, while the draft specification moves tasks to the `io.modelcontextprotocol/tasks` extension (SEP-2663).